**I wrote a loop that handles `agent.custom_tool_use` events by checking `evaluated_permission`. Good enough to ship on Claude Managed Agents?**

Probably not yet. In Claude Managed Agents (beta), a basic loop that runs allowed custom tools and asks a person about `ask` calls has three kinds of gaps. It has no handling for a dropped event stream or a process restart. It leaves confirmation requests for built-in tools and MCP tools unanswered. And if a call closes while your reviewer is still deciding, for instance because of an interrupt or because another client denied it, the loop executes the tool anyway.

For production code in Python, TypeScript, or Go, consider the SDK's tool runners, which take care of reconnecting. Otherwise you have to write the reconnection logic yourself.